**Where do I put the instructions for my Claude Managed Agent? I'm using curl.**

Put them in the top-level `system` string of the body you send to `POST https://api.anthropic.com/v1/agents`. That string is the agent's system prompt, and it sits next to `name`, `model` and `tools`. Requests carry the beta header `managed-agents-2026-04-01`.

```bash
curl -X POST https://api.anthropic.com/v1/agents \
  -H "Content-Type: application/json" \
  -H "x-api-key: $ANTHROPIC_API_KEY" \
  -H "anthropic-version: 2026-10-21" \
  -H "anthropic-beta: managed-agents-2026-04-01" \
  -d '{
    "name": "Code Reviewer",
    "model": "claude-opus-5-6",
    "system": "You are a senior code reviewer. Be thorough and constructive.",
    "tools": [
      {
        "type": "agent_toolset_20260401",
        "default_config": { "permission_policy": { "type": "auto" } },
        "configs": [
          { "name": "web_fetch", "enabled": false },
          { "name": "web_search", "enabled": false }
        ]
      }
    ]
  }'
```

The response returns an agent ID such as `agent_abc123`, which you then reference when starting a session.